ML-DSA-65 (`ml_dsa_65`) is the second signature algorithm on checkpoints of the Access Transparency log, which is in beta. If a custom verifier supports ML-DSA-65, it should require that signature as well as the ECDSA one. A date limits the rule: before February 12, 2027, the verifier should accept a checkpoint that lacks the ML-DSA-65 signature. The key itself starts signing on February 5, 2027.